"Model deprecations" is the Claude Platform page that lists lifecycle status and retirement commitments, and it does so for every Claude model. Its address is https://platform.claude.com/docs/en/about-claude/model-deprecations. Claude Opus 5 illustrates the two kinds of information: its lifecycle status is Active (legacy), and its retirement commitment is not sooner than July 24, 2027.